The token alarm on a recruiting platform's résumé screener has never fired, even in its busiest hiring weeks. It watches one Claude model, and its check always finds no usage.

The check calls the Usage and Cost Analytics API with a filter, a list of values that narrows the results. Most dimensions that can be grouped by have such a filter, and it works whether or not the request also groups. A misspelled model name is the first suspect here: it matches nothing, and the API raises no error about it.

A request that groups by model and drops the filter shows the exact names that have usage. The corrected check can then filter without grouping:

```text
GET /v1/organizations/analytics/usage?starting_at=2026-09-01T00:00:00Z&ending_at=2026-09-08T00:00:00Z&models[]=claude-sonnet-5
```

Direct calls to this beta API send `anthropic-beta: analytics-usage-cost-2026-08-24` and `anthropic-version`.